`option.WithHeaderDel("X-Api-Key")` in Go, and its equivalents in the Python, TypeScript, PHP and Ruby SDKs, should be deleted on the move to Claude API version `2026-10-21` when their purpose was to send only an authentication token. Rewriting them to strip `Authorization` would throw away the token itself. The replacement is to make the token the client's single credential. With nothing passed in code and both `ANTHROPIC_API_KEY` and `ANTHROPIC_AUTH_TOKEN` set, the client picks the key.